**Source types that `extraKnownMarketplaces` loads**

`extraKnownMarketplaces` is the Claude Code setting where you write a marketplace source, the location of a `marketplace.json`, as the `source` object. Six types load there: `url`, `github`, `git`, `file`, `directory`, and `settings`. The types `skills-dir`, `hostPattern`, and `pathPattern` fail with `Unsupported marketplace source type`, and `npm` fails with a message of its own. On the command line, `claude plugin marketplace add` never produces an `npm`, `settings`, `skills-dir`, `hostPattern`, or `pathPattern` source.